A last-call message tells a Claude model in an agent loop that its next call is its last, so that it answers rather than being cut off. It is the signal for limiting calls: the model sees it, and nothing enforces it. The stop for calls is a cap on calls per task, which the application's own code enforces and the model can't see. Because some Claude models treat harness text in or right after a tool result as a possible prompt injection, the target model's behavior needs checking before the message is added.